Halfway through a long research conversation in a consulting app, one user asks the assistant to start filing findings in an issue tracker. The developer doesn't want to edit the shared agent, which all customers use. Claude Managed Agents allows a change for that session alone.

While the session is `idle`, `sessions.update()` can replace `agent.tools` and `agent.mcp_servers`, the list of MCP (Model Context Protocol) servers that the agent connects to. The change is a session-local override and doesn't touch the agent object. Both fields are replaced, so the update includes the existing entries worth keeping.

Credentials follow a different rule. `vault_ids`, which attaches the vaults that store MCP credentials, is create-only and can't be changed on an existing session. If the tracker needs a credential, its vault has to be attached when the session is created.